Moving a Model Context Protocol (MCP) tool to the standardized name format involves both code and documentation, and the tool's author should update each of them. Implementers should also have a migration guide available to help them change their tool names. These two SHOULD recommendations appear in the backwards compatibility guidance of SEP-986, "Specify Format for Tool Names", created on 2025-07-16. Protocol changes made after that proposal became Final are found in the current specification's changelog.